An engineer at a game studio has built a Model Context Protocol (MCP) server that can hand level-design files to an AI assistant. The handlers work, but he hasn't yet told connecting clients that the server shares data at all.

Sharing such data is what MCP calls resources: URI-identified content that gives a language model context. The MCP 2026-07-28 specification says that a server supporting resources MUST declare the `resources` capability, so this step is required. His declaration can look like this:

```json
{
  "capabilities": {
    "resources": {
      "listChanged": true,
      "subscribe": true
    }
  }
}
```

The `resources` key is the mandatory part. The two flags inside it are optional: `listChanged` advertises notifications when the list of resources changes, and `subscribe` advertises update notifications for specific resources.